Halfway through tuning a real estate listing assistant on the Claude API, the developer sees a setup hit the wait time he was aiming for. He wants to know whether he can stop and ship.

A measured latency search on an eval ends in four ways. The plan is done: every lever has a measurement, and the sweep of model, effort and thinking and the combinations of changes have run. The target is met. The budget or time is down to what was held back. Or the person who commissioned it says stop, in which case nothing more is billed and what stands is reported.

In the first three cases the closing stages still run, from choosing the two results through the final re-run. His case is the second, so he can stop searching, then choose the results, remove each kept change once and re-run.